**What is the `next_page` string in the RBAC group members response?**

*Question:* My response from the RBAC group members call ends with a long string under `next_page`. What am I supposed to do with it?

*Answer:* Send it back. In the Claude API's beta List RBAC Group Members response, `next_page` is a token that you supply as the `page` query parameter of the subsequent request to retrieve the next page of data. With the token stored in a shell variable:

```bash
curl "https://api.anthropic.com/v1/organizations/rbac_groups/$RBAC_GROUP_ID/members?page=$NEXT_PAGE" \
    -H 'anthropic-version: 2026-10-21' \
    -H "Authorization: Bearer $ANTHROPIC_API_KEY"
```

The field's type is string or null, so your code has to handle a null value as well. This endpoint is part of the RBAC Groups API, available to Claude Enterprise organizations only.